"Too many requests" was the only error that a farm cooperative's developer saw when uploading the crop-rotation plugin from the command line. He waited, ran the command again, and found two identical versions.

Automatic retries explain it. By default the SDK and the `ant` CLI send a failed request again by themselves, so one call can send a Plugins API upload on Claude Platform up to three times, and the caller sees only the last response. An earlier attempt might have stored the upload even when that last response means nothing was stored.

If the last response is a `429`, or a `409` with no `error_code`, find out whether the upload was stored before sending it again. For Create a version, list the plugin's versions and look for one of yours that is newer than the `latest_version_id` recorded before the upload.